A language-tutoring startup has a PHP prototype that sends Claude a single student question and echoes the reply. The team now has three wishes. Students should be able to go back and forth with the tutor, the tutor needs standing directions from the company, and the app should know why a reply ended.

All three wishes line up with core patterns of the Messages API, the Claude API interface that the PHP SDK reaches through `$client->messages->create`. Back-and-forth exchanges fall under multi-turn conversations. Standing directions are the topic of system prompts, and the question of why a reply ended belongs to stop reasons. Anthropic's guide "Using the Messages API" covers these three along with other core patterns, at https://platform.claude.com/docs/en/build-with-claude/working-with-messages. It is the recommended reading after a first API call, because Messages API patterns appear in every Claude integration.